**Q: I ran Clinical Trial Forecast twice on identical files and got two different probabilities. Surely that means something broke?**

A difference between runs does not mean it broke. The README for Anthropic's Clinical Trial Forecast skill says plainly that two runs on the same files give different numbers. Its advice is that when a decision matters, you should run the skill more than once and compare the results, so having two runs side by side is what it recommends. Also read the closing message of each run. It lists the papers that the run wanted and could not find.